**Q: I'm in Manual mode with Auto turned off, on Vertex AI. I assumed only I decide which shell commands run in the Claude tab. Why was one stopped?**

Your provider can stop commands too. Claude Desktop v19.39161.1 (December 17, 2026) changed Manual mode in the Claude tab on third-party deployments so that the model provider checks shell commands, even with Auto mode off. A command that the provider flags doesn't run.

The change applies on these providers:

- Amazon Bedrock, except with Sonnet 4.5, Opus 4.1, and older models
- Vertex AI
- Foundry
- Claude Platform on AWS
- Claude Models on Google Cloud (Anthropic managed)

Since Vertex AI is on that list, a flagged command there is held back in Manual mode.